Where a Google Ads campaign runs, in which languages, on what schedule and with what spending rules can all be set from a Claude chat. Locations, languages, ad schedules, budgets, bidding strategies, max CPC (cost per click), and target CPA (cost per acquisition) and ROAS (return on ad spend) are among the changes listed for Windsor.ai for Paid Media. Claude requests the user's confirmation for every such change.